`HasLicense()` is a method on the Custom UI manager (`ICustomizedUIMgr`) in the Zoom Meeting SDK for Windows. The Custom UI example in the Zoom plugin from Anthropic's knowledge-work-plugins repository treats this check as optional. A return value other than `SDKERR_SUCCESS` leads the app to print a warning, and setup carries on without aborting.

```cpp
// Optional: check license (log warning, don't abort)
err = pCustomUIMgr->HasLicense();
if (err != SDKERR_SUCCESS) {
    std::cout << "WARNING: HasLicense returned " << err << std::endl;
}
```